The `Json` property of a response content block is the bridge from Claude's reply to the next request in the Anthropic C# SDK. Each block's `Json` goes into a `ContentBlockParam`, and the resulting list becomes the `Content` of an `AssistantMessageParam`. `Select` and `ToList` require `using System.Linq`. Here `first` is the earlier result of `Messages.Create`.

```csharp
using System.Linq;

var assistantTurn = new AssistantMessageParam
{
    Content = first.Content.Select(b => new ContentBlockParam(b.Json)).ToList(),
};
```